At a podcast network, a producer built a daily agent that drafts show notes, then went on leave. The drafts have started coming out wrong. An administrator of the network's self-hosted Claude Managed Agents server wants to edit the job, trigger a test run, or at least halt it.

The job is a scheduled deployment, an agent that the server runs at set times, and permissions on it are split. Only its creator can update it, unpause it, or run it manually. An administrator can read, pause, or archive anyone's scheduled deployment.

So the administrator can read the producer's scheduled deployment and pause it today. Editing it and starting a manual run have to wait for the producer. Pausing has a consequence to weigh first: because unpausing is also reserved for the creator, the show notes stay stopped until the producer turns the schedule back on.